**The outer session's role in choosing changes**

The outer session is the main conversation that runs an eval hill-climbing loop on a Claude-powered app. It does not read transcripts; when choosing changes, it sees scores only. Transcript reading falls to the analyzer subagent, which is given train data and nothing else. This division provides the data-isolation guarantee: content from the held-out test set cannot leak into a proposed change, because whatever proposes changes never sees it.